**What the Developer Keys page supplies to Claude for Education**

In Canvas, **Admin -> Developer Keys** is where the Claude LTI Developer Key is created, and administrators return to it while enabling the Canvas connector in Claude for Education organization settings. The connector's settings modal asks for an identifier generated for that key. The value to copy from this Canvas page is the Client ID.